A nurse on a hospital quality team spends her days opening records one by one and copying out the details that show whether a patient's treatment should change. She wants to know if any health system has shortened that work.

Anthropic's case study reports that Qualified Health and the University of Texas System have. With Claude, they complete in minutes chart reviews that previously required extensive manual abstraction, the work of pulling information out of records by hand. Qualified Health's platform, built with Claude Sonnet 4.5, extracts and synthesizes relevant details from each patient's chart. The two organizations use it to identify patients who benefit from medication optimization, therapeutic intervention or further discussion. Eligible patients are routed into clinicians' workflows with supporting documentation, so a clinician still reviews what was found.